**What goes in `config` when I create a Claude Managed Agents environment from Ruby? I want limited networking that still permits package managers and MCP servers.**

Set the config `type` to `"cloud"`, then nest a `networking` hash with its own `type` of `"limited"` and the two allow flags:

```ruby
environment = client.beta.environments.create(
  name: "my-dev-env",
  config: {
    type: "cloud",
    networking: {type: "limited", allow_package_managers: true, allow_mcp_servers: true}
  }
)
puts "Environment ID: #{environment.id}"
```

The printed ID begins with `env_`. A session takes that value as `environment_id:` in `client.beta.sessions.create`. Creating an environment through the Ruby SDK suits cases where you must provision programmatically; otherwise the recommended approach is a version-controlled file synced with the `ant apply` CLI command.